After each online tournament, a chess site's script writes commentary on the best games with the Claude API. Its author first thought of letting the script borrow his own Okta login, then asked what kind of Okta identity a program should have.

For Workload Identity Federation, where a workload swaps an Okta-issued token for a short-lived Anthropic access token, the identity is a service application. In the Okta Admin Console he creates a new app integration of type **API Services**, the OIDC machine-to-machine type. Okta generates a **Client ID**, and he notes it down: with the `client_credentials` grant, Okta sets the token's `sub` claim to that ID, and Anthropic's federation rule can match on it.

His screens may not follow any single walkthrough, since the exact navigation depends on the Okta org configuration and the admin console version.